**Troubleshooting: "I set up my second remote MCP server like the first, and I am stuck"**

**Situation.** A developer has one third-party remote MCP server working with the Claude API through the MCP connector, the feature that lets Claude use such servers. They copy their notes to add a server from another company and cannot complete the connection.

**What to suspect.** The notes describe the first company's server. Remote MCP servers are deployed by different companies, and each company writes the connection instructions for its own server. Directions for one are not directions for another.

**What to check, in order.** Repeat the three connection steps for the new server:

1. Have you reviewed the documentation for this particular server?
2. Do you have the authentication credentials that this server needs?
3. Are you following the connection instructions from the company behind this server?

**Whose instructions apply?** The deploying company's. That holds even when the server appears among the examples in Anthropic's documentation, because those examples are third-party services that Anthropic neither owns, operates nor endorses.

**A related question after connecting.** Some developers then ask which special MCP rule decides when Claude calls the new tools. No separate rule applies: once connected, remote MCP tools share the triggering behavior of every other tool. Reason about them as you would about any tool that Claude has been given.